A market research startup produces reports covering two hundred competitors at a time. The work has stages: gather notes on each company, compare the companies within each sector, then merge everything into a single report. The developer has been imagining a crowd of workers that split up the companies and regroup between stages, and has begun hand-writing a scheduler for it.

Claude Managed Agents, which is in beta, has a feature for this pattern called dynamic workflows. In a dynamic workflow, many agents work through a job's pieces in phases. The feature suits a team of agents or work that fans out, and the report is such a case: the companies are the pieces, and gathering, comparing and merging map onto phases.

One planning point comes with the design. Each agent in the run uses tokens, so the session needs a budget.